**Q: What does the sample self-check script in the mcp-builder skill's TypeScript SDK v2 guide actually assert? I'd like to model mine on it.**

The script in Anthropic's mcp-builder guide relies on strict `node:assert`. It compares the tool names returned by `client.listTools()` with an expected list, invokes tools through `client.callTool({ name, arguments })`, asserts that `isError` isn't set on the result, reads `structuredContent`, and finishes with `client.close()`. A condensed version, given a connected `client`:

```typescript
import { strict as assert } from "node:assert";

const { tools } = await client.listTools();
assert.deepEqual(tools.map(tool => tool.name).sort(), ["example_get_user", "example_search_users"]);

const search = await client.callTool({
  name: "example_search_users",
  arguments: { query: "john", limit: 5, response_format: "json" }
});
assert.ok(!search.isError);
const page = search.structuredContent as { users: { id: string }[]; total: number };
assert.ok(Array.isArray(page.users));

await client.close();
```